**Five breakout room roles in the Zoom Windows Meeting SDK**

Creator, Admin, Data, Assistant and Attendee are the 5 roles involved in breakout rooms in the Zoom Windows Meeting SDK. A developer who needs rooms created, configured, managed, joined or left will find these roles and those operations in one breakout rooms guide. That guide, and the count of roles, come from zoom-meeting-sdk-windows, a skill in the partner-built Zoom plugin hosted in Anthropic's knowledge-work-plugins GitHub repository.